# Peer Review: Correcting a Study Summary of the 4D Framework

A student drafted this summary after the 4D Framework lesson in Claude Academy's AI Fluency for Students course. The four Ds of this framework, also called the AI Fluency Framework, are Delegation, Description, Discernment and Diligence.

> "Delegation just means handing tasks to AI. Description is step two and Discernment is step three, and each happens once. This lesson covers everything about the framework."

**Comment on sentence 1: incomplete.** Task delegation is only one of the three components of Delegation. The draft omits the other two, problem awareness and platform awareness.

**Comment on sentence 2: incorrect.** Description, which is communication with an AI, and Discernment, which is critical evaluation, do not run once and stop. They work together in a continuous loop of feedback and improvement. The draft also misses the effect of that loop, which is that AI changes from a tool into a thinking partner.

**Comment on sentence 3: incorrect.** The lesson in the student course is an introduction. A different course, "AI Fluency: Framework and foundations", holds the full breakdown along with many practical exercises.

**Suggested revision:**

> "Delegation combines problem awareness, platform awareness and task delegation. Description and Discernment feed each other in a continuous improvement loop that makes AI a thinking partner. This lesson introduces the framework, and 'AI Fluency: Framework and foundations' provides the complete breakdown and more practice."